Two attempts, two failures. A bike-sharing company's developer wants to fetch the cases that Anthropic sends for investigation. He first tried the admin credential that the team made long ago, then one from the test organization where he usually experiments.

Both results follow from how Claude Platform grants access to the Safety Cases API, a beta part of the Compliance API. A Console Admin API key gets this access only if it is created while the API is available to the organization. The old key predates that moment, and it never gains the access, so waiting changes nothing. The second key fails for a separate reason: a test organization's keys don't get the access.

What works is a new Console Admin API key, created by an organization admin in the non-test organization while the Safety Cases API is available to it.